A survey-software company lets clients question Claude freely about their results and keeps safety data in its own bucket. Two accounts puzzle the developer. One client failed the eligibility check. Another client serves Claude onward to customers of its own and asks whether they are covered too.

Enterprise Frontier Safeguards (EFS), in beta for customer traffic, reaches neither the failed client nor those downstream customers through the survey company.

The survey product is promptable (open-ended prompts and output), so each client must be eligible. The one that isn't gets no EFS, and its requests go through a separate workspace with EFS off. A second workspace is needed because EFS applies to every request in a workspace that has it on.

For the second account, coverage stops at the survey company's direct customers. A client's own customers can't get EFS through it.